**Q: Does the Clinical Trial Forecast skill treat the summary differently from the rest of the report when cutting length?**

A: Yes. Step 5 of the `condense_part.md` prompt, in Anthropic's anthropics/life-sciences repository, reads: "A Summary part is condensed only by cutting whole bullets or sentences of lower load, never by shortening the sentences that remain." Load refers to how much of the forecast's uncertainty a point carries, according to a ranking supplied in the prompt. In practice, Claude is asked to decide for each bullet or sentence of the Summary whether it stays or goes. Lower-load ones are removed whole, and those that are kept are not shortened.